**How to test a plugin's behavior before submitting it to the Claude plugin directory**

The developer portal for the Claude plugin directory checks a plugin automatically, first through validation in the submission form and then through a scan after submission. Both look at how the plugin is built. Neither tells you whether the plugin helps the people who install it, so that testing is yours to do before you submit. It has two parts: the plugin's output, and how the plugin loads on the surfaces your users will use.

**Step 1: Compare output with and without the plugin.** Gather real prompts of the kind your users will write. Run the plugin's skills on them, then compare the results with what Claude produces for those prompts without the plugin. In Claude Code, Anthropic's command-line coding tool, the command `claude plugin eval` runs this comparison for the whole plugin. You can also measure one skill at a time.

**Step 2: Load the plugin on each surface.** List every surface on which your users will use the plugin, and load it on each one to see how it loads there.

Keep `claude plugin eval` distinct from this optional command:

```bash
claude plugin validate ./your-plugin
```

Run from the folder that contains your plugin folder, `claude plugin validate` only checks that your files are well-formed, catching syntax and schema errors. Seeing `✔ Validation passed` says nothing about the quality of the output that the plugin's skills produce.